**Q: My market-research assistant runs on Claude Opus 5.6 with a search tool and prints pages of results for simple lookups. What can I tell it, and where does the instruction go?**

Place this at the start of your system prompt:

```text
Keep each tool output small. Use narrow search terms and print only the few lines or the one section you need. Widen only if the first look misses. The reader sees only your final answer, not your research, so anything you found and left out is lost to them.
```

It's meant for non-coding agents with search or document tools that read more than the task needs, and it isn't recommended for coding. In Anthropic's testing it slightly lowered scores on web research and workflow evaluations, so check quality on your own tasks before shipping it.